**Skills as living documents: three kinds of feedback**

Anthropic's Complete Guide to Building Skills for Claude calls skills living documents and tells authors to plan on iterating from feedback of three kinds. Undertriggering signals are the skill not loading when it should, users manually enabling it, and support questions about when to use it. Overtriggering signals are the skill loading for irrelevant queries, users disabling it, and confusion about its purpose. Execution issues are inconsistent results, API call failures and the need for user corrections.